Update Bundle Repositories, the beta Claude API endpoint that replaces a Claude Tag Bundle's GitHub repository lists, treats a missing list differently from an empty one. When the body omits `repositories` (write access) or `read_only_repositories` (read-only access), that list stays unchanged. When the body sends null or an empty list, that list is cleared. This body clears the read-only list and leaves the write-access list alone:

```json
{
  "read_only_repositories": []
}
```